**Q: A colleague told me the session retention feature for Claude Desktop was already live when it was announced, at least for organizations on the third-party setup. Was she right, or was it a preview of something coming later?**

She was right. Anthropic's changelog entry of Sep 10, 2026 said session retention was "available now" for organizations that run Claude Desktop on third-party (3P), the setup that sends model inference through a provider the organization configures. As of that date, admins at those organizations could have idle chat, Cowork and Code sessions permanently deleted from people's devices, together with the files the app stored for them, after a chosen number of days.